**The life of a skill under Terraform: from folder to versions**

A skill is a folder of files built around a `SKILL.md` file. In the Anthropic Terraform provider, the `anthropic_skill` resource describes that folder with one `file` block per file.

```hcl
resource "anthropic_skill" "brand_guide" {
  # ...
  file {
    path   = "brand-guide/SKILL.md"
    source = "skills/brand-guide/SKILL.md"
  }
  file {
    path   = "brand-guide/logo.png"
    source = "assets/logo.png"
  }
  file {
    path    = "brand-guide/tone.txt"
    content = "Use short sentences."
  }
}
```

*Declaring.* The `path` argument places a file inside the skill. The file's data comes from exactly one of two arguments: `source` points to a file on disk, which can be binary like the logo above, and `content` holds text written in the configuration. All paths share one top-level folder, `SKILL.md` sits directly in that folder, and the `name` in the `SKILL.md` frontmatter must equal the folder's name, here `brand-guide`.

*Versioning.* An apply that changes any file publishes a new version, and the `latest_version_id` attribute shows the newest one. An agent whose `skills` argument lists the skill with no `version` uses the latest version, so an edit to `tone.txt` reaches that agent without a change to the agent's own configuration.

*Outside publishing.* A version can also be published without Terraform. The next plan then carries a "Skill changed outside Terraform" warning, although it can't show how the files differ. Terraform proposes to publish the declared files as a new version, and the next apply does so. An edit that exists only in the outside version has to be copied into the declared files if it should be part of what Terraform publishes.